"Get extra support" is the Claude Platform option that runs through Anthropic's sales team. Customers who contact sales can get five things: Anthropic-supported onboarding, custom rate limits, billing via monthly invoices, prompting support and deployment support. Anthropic aims the option at customers of Claude Platform, its offering for building on the Claude API, who need custom rate limits or hands-on help.